**Q: My prompt template for a Claude persona has rules and sample replies. How do I drop in whatever the end user typed?**

One pattern comes from Anthropic's AcmeBot role prompting example. The user turn starts with a sentence that introduces the question, followed by a template placeholder inside XML tags:

```text
Here is the user query for you to respond to:
<user_query>
{{USER_QUERY}}
</user_query>
```

`{{USER_QUERY}}` is the placeholder that you replace with the end user's actual text. The `<user_query>` tags mark where that text begins and ends. In the example, the same user turn continues below the closing tag with "Your rules for interaction are:" and then the guidelines for specific situations. The persona itself, AcmeBot, is defined separately in the system prompt.